**Design note: planning Claude Cowork projects for a Team or Enterprise organization**

This note sets out what differs by plan when an organization uses classic projects, the Claude Cowork workspaces that group related tasks with their own files, context, instructions, and memory.

**Platforms.** Cowork runs on desktop on every paid plan: Pro, Max, Ultra, Team, and Enterprise. Web and mobile carry extra conditions. Pro, Max, and Ultra have Cowork there, Team has it in beta, and Enterprise has it when an owner enables it. An Enterprise rollout that counts on browser or phone use therefore needs that step from an owner.

**Sharing.** Project sharing is available on Team and Enterprise plans, and Cowork projects are shared the same way as projects in Claude. A person in the organization can be given one of two access levels, "Can view" or "Can edit," and that access can be changed or removed later. Group sharing is in beta for Enterprise plans.

**Classic projects and the new version.** The two kinds of project have different limits:

| Need | Classic projects | New version of projects (beta) |
|---|---|---|
| Share with people in the organization | Yes, on Team and Enterprise plans | Can't be shared |
| Use in Claude Code | Not available | Works where it's turned on |

A team whose priority is giving colleagues view or edit access should plan around classic projects. A team that wants a project inside Claude Code needs the new version turned on, and should expect not to be able to share that project.